A travel-app developer named Tomasz has an MCP client that forwards a city name to a server in a request header. "Krakow" goes through, but he wonders what to do when a user types "Kraków".

In the Model Context Protocol (MCP) Streamable HTTP transport, version 2026-07-28, tool parameters marked `x-mcp-header` are mirrored into `Mcp-Param-{Name}` headers. RFC 9110 limits header field values to visible ASCII (0x21-0x7E), space (0x20) and horizontal tab (0x09). Some values cannot be safely sent as plain ASCII, for example those with non-ASCII characters, control characters, or leading or trailing whitespace. For these, the client MUST take the UTF-8 representation, Base64-encode it and wrap it like this:

```text
Mcp-Param-{Name}: =?base64?{Base64EncodedValue}?=
```

Tomasz therefore sends "Krakow" as plain text and applies the Base64 wrapper to "Kraków", whose "ó" falls outside ASCII.